A roofing contractor schedules crews across several neighborhoods and has learned that a forecast for the whole region says little about the street where a roof is open to the sky. She already works in Claude and wonders whether weather for a precise spot can be brought into it.

The Claude marketplace lists a plugin called AccuWeather®, under the description "Hyper-local forecasts & alerts". According to that listing, AccuWeather® provides hyper-local weather forecasts with real-time alerts and detailed updates, which matches her need for both a narrow forecast and word of changes as they happen. To get it, she opens the listing at claude.com/marketplace/plugins/accuweather and selects "Add to Claude", a link that opens in a new tab.